A news briefing app gives readers three switches: look things up online, show references, and answer faster. The developer finds that flipping any switch mid-conversation makes the next Claude request lose most of its savings, even though the visible instructions are unchanged.

Each switch maps to a setting that affects prompt caching, which stores the prompt prefix in the order `tools`, `system`, `messages`. Enabling or disabling web search modifies the system prompt, and so does enabling or disabling citations. Switching between `speed: "fast"` and standard speed likewise invalidates the system and messages caches. In all three cases the tools cache remains valid, while the system prompt and conversation history lose their cached state. The app keeps its cache hits if these three settings are chosen at the start of a conversation and held steady afterward.